Applying a batch of suggestions as tracked changes in a document that has Track Changes off makes Claude for Word switch the feature on for those writes. To mark this, it puts a random identifier in the document and deletes it after Track Changes is off again. A copy goes to local storage with the batch's start time and any path or URL the document has; if left behind, it has no expiry and remains until a later batch overwrites it or the pane opens in a document with that identifier. The document value is named `claude.trackingSwitchedOn`.